One question per response is the pace set for gathering requirements for a new Claude Agent SDK project. Claude is instructed to open with only the first requirement question, hold until the user replies, and then continue; several questions should never share a response. The broader aim stated is an interactive and educational experience. These instructions come from the `/new-sdk-app` command of the Agent SDK Development Plugin (`agent-sdk-dev`), hosted in the anthropics/claude-plugins-official GitHub repository.